Family-tree exports can be enormous. In a genealogy app, Claude opens one such file to check a single birth date, and the whole export comes back as the result. The developer wants a ceiling on how much text a read returns.

The Claude API text editor tool has an optional field for this, `max_characters`, which caps the output of its `view` command. It goes in the tool declaration (8000 is this app's own choice):

```json
{
  "type": "text_editor_20250728",
  "name": "str_replace_based_edit_tool",
  "max_characters": 8000
}
```

`view` is the reading value of `tool_use.input.command`. It takes a `path` and an optional `view_range`, and it serves both kinds of target: for a file the handler returns the contents, and for a directory it returns a listing. The app's code performs the read locally, after confirming that the model-supplied `path` stays inside the project root.